**Reassembling a Managed Agents session spread over several traces**

A single OpenTelemetry trace may hold only part of a Claude Managed Agents session. If your application sends a later request from a new root trace, that request's spans are recorded in a different trace from the earlier ones. Turning on multiagent orchestration can also give the session several threads. To view everything at once, with every thread included, query across traces in your observability platform and group the spans by `anthropic.session.id`.